**Who removes the hidden character**

Sofia, a QA analyst, runs into the same complaint twice in one week. Claude Code says a command holds a character she can't see and declines to run it. The first time it happened in the middle of ordinary work. The second time it happened when she used a shared skill from her team.

Both refusals come from Claude Code's PowerShell tool, which rejects commands containing U+FEFF (byte order mark) or U+180E (Mongolian vowel separator). Who acts depends on where the command came from.

For a command Claude wrote, as in her first case, she has nothing to fix, because the message tells Claude how to rewrite the command.

For a skill or command file, the message follows this text:

```text
No shell command in <name> was run
```

That was her second case. The character sits in the file itself, so Sofia has to find it there and remove it.